Keeping a React chat view in step with a Zoom Video SDK for Web session takes an initial load plus event listeners. In the partner-built Zoom plugin of anthropics/knowledge-work-plugins, starting values come from `chatClient.getHistory()`, `chatClient.getReceivers()` and `chatClient.getPrivilege()`. Updates arrive through `client.on` subscriptions to `chat-on-message`, `chat-privilege-change`, `user-added` and `user-removed`. Every subscription has a matching removal on cleanup:

```typescript
client.on('chat-on-message', handleMessage);
// in the cleanup function
client.off('chat-on-message', handleMessage);
```

All of this happens in one `useEffect` of the `Chat` component, whose dependency array is `[client, chatClient]`.